**Reserving a slot before the arguments exist**

At the moment Claude begins a tool call in a streamed Messages API response, the block already has a position in the content array, but its arguments have not been sent. They follow as strings, one `partial_json` piece per `input_json_delta` event, and together they form the actual input. Until then an empty object holds the place. That is the `input: {}` found in `content_block_start` for a `tool_use` block, so code should never pass it to the tool. Pairing an object placeholder with string deltas is intentional.